Token Weather, the Claude Code mod that forecasts context window use in a band above the prompt, keeps a history of readings for its chart of recent turns. That history resets in two cases: when the Claude Code session starts, and when the plugin reloads. Readings from before either event no longer appear in the chart. The mod lives in the anthropics/claude-code-playground repository.